**`/<plugin>:<directory>`: command names of Claude Code plugin skills**

`/<plugin>:<directory>` is the pattern Claude Code uses to name the command that runs a plugin's skill. The first part is the plugin's name, and the second is the directory that holds the skill's `SKILL.md`. In a plugin called `my-plugin`, the file `skills/review/SKILL.md` therefore runs as `/my-plugin:review`. A `name` field in the skill's frontmatter replaces the last segment only. The plugin prefix, `my-plugin:` in this case, remains in place.